An integration engineer has learned that one vendor's system responds best to questions phrased a certain way. That could change with the vendor's next update, so he wants a sensible home for it in the Claude for Financial Advisors plugin.

Provider files exist for this. They hold what is particular to asking one provider's system, the things that change when that system does: how to word a question to it, which conversation a question belongs in, and what to do with an answer only it gives. The general path and a real example are:

```
providers/<provider>/<job>.md
providers/cais/ask-caisey.md
```

Each provider gets one folder. The engineer does not choose its name freely: Anthropic's contributing guide has the folder named as the provider's connector is keyed in `.mcp.json`, the file that declares the plugin's connectors.